**TIMESTAMP_NTZ, TIMESTAMP_TZ and other timestamp notes**

`TIMESTAMP_NTZ` and `TIMESTAMP_TZ` are Snowflake's timestamp types without and with a timezone, respectively. They appear in the SQL dialect reference of the data-context-extractor skill, part of the data plugin in Anthropic's knowledge-work-plugins repository. The same reference says BigQuery has `TIMESTAMP_TRUNC()` and keeps times in UTC by default, and it gives a timezone-conversion syntax for two more dialect groups.

```
PostgreSQL/Redshift:  AT TIME ZONE 'UTC'
MySQL:                CONVERT_TZ()
```